**Questions and answers about `/commercial-legal:customize`**

This skill belongs to the commercial-legal (Commercial Counsel) plugin in Anthropic's claude-for-legal repository, and it edits the practice profile that describes a team's contract work.

*What does moving risk posture from middle to aggressive do?* Posture is conservative, middle or aggressive, and it shapes fallback positions and escalation triggers. In the skill's example, going aggressive lets more vendor-friendly positions pass unflagged and raises the `[review]` bar.

*Can that setting clash with another?* Yes. Paired with "every redline needs GC approval", it makes the profile inconsistent, as does a purchasing-side playbook position in a sales-side profile. Claude is told to flag such tension and ask which the user wants.

*Where are approvers kept?* The People group holds the escalation chain and lists approvers by dollar threshold and clause type. `/escalation-flagger` includes a newly added approver by default for the matching risk band.

*Does tightening a fallback rewrite old records?* In the skill's example of a liability cap fallback cut from 12 months to 6 months, `/review` flags anything above 6 months as a deviation, but existing deal-debrief entries stay as logged.

*What else is adjustable?* NDA triage preferences define green, yellow and red for inbound NDAs. Review preferences cover redline style, explanation depth and default stakeholder summaries. House style spans document format, signature block, renewal-alert channel and deviation-log format. Workflow holds matter workspace paths, intake path and renewal watcher cadence, and Integrations tracks Ironclad, DocuSign, Slack and document storage status with fallbacks.

*Which edits reach other plugins?* Company name, industry, jurisdictions, practice setting and stage go to `~/.claude/plugins/config/claude-for-legal/company-profile.md`, and Claude is to note that all 12 plugins are affected.